Doubt about what happened since the backup is enough to change how you restore a self-hosted Claude Managed Agents database. Pauses placed on agents after the backup, risk-detection pauses among them, are lifted by the restore. Only certainty on two points, that no agent was paused and that no sandbox was force-stopped, lets you go straight to the restore steps. Otherwise use "Keep a pause through a database restore", which hands off to those steps itself.